The `get-trusted-access-program` subcommand of `aws bedrock`, called with the `anthropic-efs-platform` identifier, reports the status of a company's application to become an Enterprise Frontier Safeguards (EFS) platform on Amazon Bedrock. A platform here is a company that serves Claude to its own end customers. Anthropic reviews the application, and approval shows up as the status `eligible`.

```bash
aws bedrock get-trusted-access-program \
  --program-identifier anthropic-efs-platform \
  --region us-east-1
```